**Q: New to Claude Linked billing. Where do a customer's tokens come from, and what is this "connection ID" for?**

Both come from the step where you link the customer. In Linked billing, part of the Claude Platform OAuth beta, linking includes a code exchange, and that exchange returns the customer's OAuth tokens along with a connection ID. The ID identifies a connection, which is the record tying the customer's Claude organization to one of your user profiles. You need the tokens and the connection ID in hand before you start calling Claude with a separate credential for that customer. The access token among them can bill only that customer, so save the tokens in a secret store.